**Q: I've been told that Claude in Slack, under the new Claude Tag product, keeps track of what's been discussed in its channels and can line up work for a later time. Is that accurate?**

Yes, both parts match Anthropic's description. In its June 23, 2026 announcement of the Claude Tag beta, Anthropic said that Claude "remembers relevant context from the channels it is in and can plan tasks for later." Two limits sit in that wording: the memory is described as covering relevant context, and that context comes from the Slack channels Claude is in. Those channels are the ones a team has chosen to give Claude access to. The beta was offered to Team and Enterprise customers.